Yui, an accounts payable clerk at a Yokohama retailer, is entering Anthropic into the supplier database because the marketing team uses Claude. The form has a field for the supplier's Japanese invoice registration number, and her manager wants it verified independently.

The value she needs is Anthropic's Qualified Billing Business Registration Number:

```
T7700150134388
```

Anthropic has registered in Japan as a qualified invoice issuing business, which lets corporate customers that are subject to consumption tax claim input tax credits for the 10% consumption tax (JCT) charged from April 1, 2026. To verify the number, Yui can look up T7700150134388 on the "Qualified Invoice Issuer Publication Site" of Japan's National Tax Agency.